**Q: Is it right that the two people behind ARIA met during the hackathon and then spent a whole day planning instead of coding?**

That is correct. Idriss Benguezzou, a French industrial-software engineer with a Master's in data/AI, and Adam Hnaien, a self-taught engineering student, met in the teammate-finding Discord channel of the Built with Opus 4.7 Claude Code hackathon. They spent all of the second day planning ARIA, their factory maintenance system, on a GitHub Project board. Every milestone, issue and acceptance criterion was scoped before the first line of code was written. Adam summed up the result: "One day of planning let us spend the rest of the week executing, not improvising."